Before a first-time user can begin chatting with Claude, one sign-up step involves a text message. The new account holder supplies a phone number, which has to come from one of Claude's supported locations, and waits for a code to arrive by text. After entering the code in the box on screen, the user finalizes the account by clicking the button labeled "Verify code."